Claude Tag lets a team add Claude to a channel in a team workspace such as Slack. Once it has been added, Claude follows along in that channel and keeps up with the whole team in real time, working in the place where the team is already working. Claude Tag is available for Team and Enterprise accounts.